`web_fetch_requests`, a counter under `usage.server_tool_use` on a Claude Managed Agents (beta) session, reads `0`. Web fetch requests have no per-request charge and are not metered, so the counter says nothing about how many fetches took place. Its neighbor `web_search_requests` behaves differently: it counts web searches, and each search is priced into the session's list cost.

```json
"server_tool_use": {
  "web_search_requests": 3,
  "web_fetch_requests": 0
}
```